`tinyphone-focus-phone` is a skill in the Tinyphone plugin for Claude. It covers using a person's own iPhone, or an old one from a drawer, as a phone with fewer apps through Tinyphone. The marketplace listing names three choices for this: Essentials, Dumbphone or iPod. The skill also covers using another mode for a while when the person needs it.